A biostatistician is sizing a pivotal study for a high-risk implant. He wants to see how approved products of the same kind were tested and what counted as success.

The Clinical Trial Protocol skill, a Claude Code skill in Anthropic's anthropics/healthcare repository, covers this in Step 2A.3a, the PMA Research Track, for Class III devices only. PMA refers to FDA premarket approval.

The step tells Claude to query the PMA Database for the device type and extract details from 3-5 approved PMAs. These are the PMA number, device name and manufacturer; the approval date, prioritizing recent approvals; the clinical trial design (RCT, single-arm, sample size); the primary endpoint and success criteria; the pivotal study requirements (number of trials, duration); and any post-approval conditions.

The skill's README states that generated protocols do not substitute for professional biostatistician review.